**Test plan for the matching rule of `str_replace`**

`str_replace` is the command of Claude's text editor tool (`str_replace_based_edit_tool`; `text_editor_20250728` for Claude 4 and later models) that substitutes one piece of text for another. It needs an exact match for the old text, and your application is responsible for confirming that there is exactly one match or returning a suitable error. The Python function under test reads the file as UTF-8 and branches on `content.count(old_text)`:

```python
def safe_replace(file_path, old_text, new_text):
    with open(file_path, "r", encoding="utf-8") as f:
        content = f.read()
    count = content.count(old_text)
    if count == 0:
        return "Error: No match found"
    elif count > 1:
        return f"Error: Found {count} matches"
    new_content = content.replace(old_text, new_text)
    with open(file_path, "w", encoding="utf-8", errors="replace") as f:
        f.write(new_content)
    return "Successfully replaced text"
```

Three fixtures cover the branches.

| Occurrences of `old_text` | Expected return value | File rewritten? |
| --- | --- | --- |
| 0 | `Error: No match found` | No |
| 1 | `Successfully replaced text` | Yes |
| 3 | `Error: Found 3 matches` | No |

A second group of tests checks what reaches Claude. The function returns only a string, so the calling code must wrap each failure in a `tool_result` block, the reply to Claude's tool call, with `"is_error": true`. Assert that flag for both failing fixtures.

Fuller wording also suits these results. For the three-match fixture, an example is "Error: Found 3 matches for replacement text. Please provide more context to make a unique match." For the zero-match fixture, an example is "Error: No match found for replacement. Please check your text and try again."